**Q: I juggle a couple of Anthropic organizations in one browser. How do I make sure I'm configuring EFS in the right one, with the right role?**

Start from the AWS Console each time. Setting up Enterprise Frontier Safeguards (EFS, in beta) on Claude Platform on AWS requires the Admin role in the Claude Console. To get it, open the **Claude Platform on AWS** service page in the AWS Console, select **Admin**, and click **Sign in**. Do this before you follow any link to a Claude Console page. A link opens in whichever Anthropic organization your browser is currently signed in to, so an earlier session could put you in a different organization from the one you intend to change.